**Absolute or relative paths inside an Agent Skill?**

*I've been putting full paths from my machine into `SKILL.md` so the agent can find my helper files. Is that the correct way to link them?*

Switch to relative paths. When `SKILL.md` refers to another file in the same Agent Skill, the path is written relative to the skill root, which is the directory containing `SKILL.md`. That applies both to documentation you link and to scripts the agent should run:

```markdown
See [the reference guide](references/REFERENCE.md) for details.

Run the extraction script:
scripts/extract.py
```

Here `references/REFERENCE.md` is the target of a Markdown link, and `scripts/extract.py` is a plain path to a script. Both start from the skill's own directory.